**Setting a starting model in Claude Code without losing my `/model` choice**

*I want new Claude Code sessions to open on a particular model, but if I switch with `/model`, I'd like that switch to stick. Is `ANTHROPIC_MODEL` the right variable?*

For that behavior, use `ANTHROPIC_DEFAULT_MODEL` instead. Claude Code 2.1.236, released August 19, 2026, introduced this environment variable to set which model a new session starts on. It acts as a default: anything you pick with the `/model` command still wins over it, and that pick carries over when you restart Claude Code. This is where it differs from `ANTHROPIC_MODEL`, which does not let a `/model` pick override it and persist in that way.